Claude, Anthropic's AI assistant, supports research and analysis in several ways. It helps a person explore research angles, it compiles findings, and it analyzes data to surface meaningful insights. Users can also upload documents to a conversation, and Claude helps them make sense of the complex information those documents contain.